**Q: Writing a Python check for "EFS is really off" after unmarking a customer. What value do I compare against, and when should it alert?**

Retrieve the customer's user profile and compare `programs.efs` with `None`. After the Enterprise Frontier Safeguards (EFS) eligibility mark is removed on Claude Platform, the field usually clears within seconds. The empty value is `null` in general, `None` in Python and Rust, `nil` in Ruby and `Optional.empty()` in Java. C# and Go name the field `Programs.Efs`.

Alert at 10 minutes. A value still present then means some features might remain in effect, and you should contact your Anthropic account team. Account for one exception: if Anthropic also approved the customer's own application, the field can keep or regain its value.